# Where Claude Desktop conversations live in Claude for Government

Claude Desktop, the desktop application with Chat, Cowork and Code modes, keeps conversation content on the user's workstation when it is connected to Claude for Government. Model requests (inference requests) travel through the Claude for Government service to the model endpoint, but they are not retained, and the service does not log request or response bodies. As a result, Anthropic cannot view these conversations. This page describes Claude Desktop only; records from Claude for Government Web are a separate matter.

## Locations on disk

Conversation content is written under the application data directory, whose path depends on the operating system:

- Windows: `%LOCALAPPDATA%\Claude-3p`
- macOS: `~/Library/Application Support/Claude-3p`
- Linux: `~/.config/Claude-3p`

Transcripts of Code sessions are the exception. They live in Claude Code's own folder in the user's home directory, `~/.claude/projects`.

## Protection at rest

Claude Desktop does not encrypt these files. Whether they are encrypted at rest depends on the workstation's full-disk encryption, such as BitLocker, FileVault or LUKS. The operating system encryption that protects connector credentials is a different mechanism and does not cover conversation content.

One more file can appear in the same place. A crash can leave a crash dump in the application data directory. The dump is unencrypted and can hold conversation text or a credential.